**Four mistaken beliefs about where preserved thinking applies**

Claude models with preserved thinking (Claude Fable 5.1, Claude Fable 5.2 and Claude Haiku 5.5 among them) verify that each replayed `thinking` block still matches the conversation that produced it. A request field set to `drop_block` or `error` opts a request into enforcement, and a request header accompanies these controls.

**"Our cloud provider skips the check."** Amazon Bedrock, Claude Platform on AWS, Google Cloud and Microsoft Foundry all run it. What varies is whether the controls are offered. Platforms that offer the betas use identical names, but each beta has its own platform list, so confirm availability first.

**"Nothing fails unless we set the field."** That can hold on some models, where an unset field yields no dropped blocks and no 400. It is false for the 5.6 models, Claude Fable 5.2 and Claude Mythos 5.2, and for Claude Mythos 5.1 on the Claude API, Vertex and Foundry. Those enforce by default, and a mismatching request with just the header is rejected with a 400.

**"A batch item would have failed if its history were bad."** While the field is unset, the Message Batches API fails no item on this check and sends no diagnosis header. It drops the failing blocks or, on some models, can let them through. Items fail only when `"error"` is set explicitly.

**"Every mismatch entry is a bug in our code."** A conversation handed to a model that cannot read its earlier thinking produces `model_binding_mismatch` entries. They are expected and unbilled, and no test to date has seen them cause a 400. The reasoning is still gone, so report the loss, but there is no harness defect to hunt for.